**Narrowing guard for `structuredContent` in TypeScript**

A narrowing guard is a runtime check that lets TypeScript treat an `unknown` value as something more specific. After SEP-2106, the Final Model Context Protocol (MCP) proposal created 2026-01-06, a tool result's `structuredContent` is typed `unknown`, so code narrows it before reading a field:

```typescript
const sc = result.structuredContent;
if (sc && typeof sc === "object" && !Array.isArray(sc)) {
  const temp = (sc as Record<string, unknown>).temperature;
}
```

The condition passes only for a non-null object that is not an array.